**Worked example: sending headers with a Claude Code plugin archive download**

A maintainer lists a plugin that Claude Code fetches as an archive from a server expecting an HTTP header. The plugin's entry in `marketplace.json` already has its two required fields: `name`, and `source`, the string or object that says where to fetch the plugin. The fragments below show only the fields added to that entry. Both techniques need Claude Code v2.1.238 or later.

**Case 1: a fixed value.** The `headers` object holds the HTTP headers that Claude Code sends when downloading this entry's archive.

```json
"headers": { "X-Team": "platform" }
```

The marketplace source, a separate object that says where Claude Code fetches the marketplace file itself, can have `headers` too. If it also defines `X-Team`, the entry's value replaces it for this download.

**Case 2: a credential that expires.** The maintainer sets `headersHelper` to a command, here a hypothetical script called `print-archive-headers`.

```json
"strict": false,
"headersHelper": "print-archive-headers"
```

The command prints the archive-download headers as one JSON object:

```json
{ "Authorization": "Bearer <token>" }
```

An entry that uses `headersHelper` must set `"strict": false`, and the line has to be written out because `strict` defaults to `true`. That boolean sets whether the plugin's own manifest, `plugin.json`, is the definitive source for the plugin's components. It deserves a look in this case, because an entry accepts every `plugin.json` field apart from the directory listing fields, including component fields such as `commands` and `hooks` alongside `description`, `version`, and `author`.